# Architecture decision record: state management for an inventory service agent

**Status.** Accepted (illustrative example).

**Context.** An agent running `claude-sonnet-5-5` on the Messages API will build an inventory service across many sessions, and single sessions may approach the context window limit.

**Options considered.**

- *Memory tool:* Claude keeps files under `/memories`, and our application executes the operations.
- *Compaction:* the server automatically summarizes the entire conversation as it nears the limit.
- *Context editing:* particular tool results are cleared on the client.

Memory can be paired with compaction and with context editing.

**Decision.** We combine memory with compaction. Compaction keeps the active context small and demands no client-side bookkeeping, while memory files hold the information that has to survive summarization.

We also adopt the multisession software development pattern, so memory files are planned and not written ad hoc. The first session is an initializer. Ahead of any substantive work, it creates a progress log (done and next), a feature checklist that fixes the scope, and a pointer to the project's startup script.

**Working rule.** The agent handles a single feature at a time. Written code does not close a checklist item: the item is marked complete once end-to-end verification shows that it works. This keeps the progress log accurate from session to session.

**Consequences.** Changing models later does not remove the tool, because it is available on every model. Storage is client-side, so retention of the files is under our control. For the record, `/v1/messages` requests using the `memory` tool are eligible for HIPAA readiness and for zero data retention, the latter with restrictions for Covered Models.